Twenty minutes of clicking through prompt-engineering guides has turned up nothing. The developer of a wedding-speech drafting tool liked the tone Claude Opus 5.5 took when she chatted with it in a Claude app, and she wants to read the background instructions it was working from there.

She is searching in the wrong part of the Claude Platform docs. Those instructions are called the system prompt, and the one that Claude Opus 5.5 uses on claude.ai and in the Claude apps is filed under the release notes. The path runs from `release-notes` to `system-prompts` to the model's name:

https://platform.claude.com/docs/en/release-notes/system-prompts/claude-opus-5-5

The last part of that address matches the model's Claude API ID, `claude-opus-5-5`. The Claude Opus 5.5 overview page also links to it, through a reference card titled "System prompt."